`zoom` results, like `screenshot` results, carry an image when an application answers Claude's computer use toolset (`computer_toolset_20260801`). The image goes inside the `content` array of the `tool_result`:

```json
{
  "type": "image",
  "source": { "type": "base64", "media_type": "image/png", "data": "iVBORw0KGgo..." }
}
```

Every other member tool (an individual action such as `left_click` or `type`) can be answered with brief text like `OK`. For `cursor_position`, that text gives the coordinates.